**Which tools does the Motherboard connector expose to Claude? I'd like the exact names.**

The Motherboard connector's listing in Claude's marketplace names twelve tools. In alphabetical order, they are `count_linked`, `describe`, `get_motherboard_guide`, `get_object`, `list_objects`, `query_ontology`, `read_cited_page`, `read_sop`, `read_source_page`, `search_objects`, `search_service_knowledge` and `traverse_link`. Motherboard is a service knowledge platform for field service teams that maintain complex equipment and robotic fleets, and the connector gives Claude access to a company's Motherboard workspace. That access is strictly read-only, meaning that the connector cannot create, change or delete anything, take actions, or post messages. Each request runs under the signed-in user's own account and role.